A mobile developer at a language school is embedding Zoom meetings in the school's app with the Zoom Meeting SDK. The project template asks for a key and a secret. A colleague sent over the OAuth client ID, and the developer suspects that the template wants something else.

The Zoom plugin's environment variables hub, published in the anthropics/knowledge-work-plugins repository, lists a separate pair of `.env` keys for this case:

```
ZOOM_SDK_KEY=
ZOOM_SDK_SECRET=
```

According to the hub, `ZOOM_SDK_KEY` and `ZOOM_SDK_SECRET` are used for the Meeting SDK or SDK-based products. It places them on their own row, apart from `ZOOM_CLIENT_ID` and `ZOOM_CLIENT_SECRET`. The developer finds the two values by opening Zoom Marketplace and going to the SDK app credentials. The plugin's `meeting-sdk` skill keeps its own `references/environment-variables.md` file for details specific to that product.